**Comparison: cheaper existing work versus newly possible work at Montgomery County Food Bank**

The results that Anthropic's case study attributes to Claude at Montgomery County Food Bank, a Texas nonprofit, fall into two kinds. Some tasks already existed and became faster or cheaper. Others were not being attempted at all.

| | Existing work made cheaper or faster | Work not previously attempted |
|---|---|---|
| Example | Driver and warehouse associate shifts; a monthly reporting spreadsheet | Benchmarking against peer food banks' Form 990 filings (the financial statements nonprofits publish) |
| Result | Biweekly overtime went from 99 hours to 11; the spreadsheet went from a week to 30 seconds | A comparison that would otherwise have needed a consulting firm |
| How it is ranked | The case study calls fleet and operations costs the clearest measure so far | President and CEO Scott Burns calls this kind of work the largest effect so far |

On the first side, Burns gave the shift analysis that Claude supported a large part of the credit for the overtime drop. The spreadsheet belonged to Data Analytics Manager Stephanie Arend, who now produces it with Claude Fable and Claude in Excel.

On the second side, Burns summed up the benchmarking and similar efforts by saying, "We're doing things we wouldn't have done but for Claude." Arend's view of Claude Fable also belongs here. She said it felt like the first model that didn't simply respond to a question or task with an answer, and that it gave her "a runway to bigger ideas and angles I hadn't even considered."